**`client.Beta.Dreams.New` (Anthropic Go SDK, beta)**

`client.Beta.Dreams.New` creates a dream, the resource that the Anthropic Go SDK represents with the `anthropic.BetaDream` type. It accepts two arguments, a `context.Context` and an `anthropic.BetaDreamNewParams` value, and takes no ID. The request it sends is POST /v1/dreams, and its return values are `*anthropic.BetaDream` and `error`. The method belongs to the SDK's beta namespace, `client.Beta`.

```go
var params anthropic.BetaDreamNewParams
dream, err := client.Beta.Dreams.New(ctx, params)
```